Turning off the Claude for Government **Claude Code** switch affects sessions of the command-line tool (early access) that are already open: requests that succeeded a moment ago all start failing with a 403. Recovery means re-enabling the switch at the same level where it was disabled, whether tenant, organization, or directory group, after which the session's next request goes through. The failing requests carry the message `Claude Code is not turned on for your organization`.